**What happens to a schema sent to the Claude API**

With structured outputs, a developer attaches a JSON schema that describes the reply, or marks a tool `strict: true` so that its input follows the tool's schema. Both uses share one grammar pipeline. Following the schema through a request clarifies several behaviors.

The schema can be refused at the outset. A 400 error means that it should be edited to drop unsupported features or a nonstandard keyword that the error identifies. A schema can also exceed the complexity limits, in which case limiting strict mode to critical tools is the first thing to try.

An accepted schema is cached. Under the feature's qualified zero data retention (ZDR) eligibility, the cache holds only the JSON schema, for as long as 24 hours after it was last used. Prompts and Claude's outputs are not stored. These terms extend to strict tool use, and restrictions apply to Covered Models.

During generation the schema constrains the output, but it is not the highest authority. If Claude refuses for safety reasons, the refusal message takes priority, the status code is still 200, and `stop_reason` reads `"refusal"`.

For that reason, the last step belongs to the application. It parses JSON output when `stop_reason` is `end_turn` and a strict tool's input when it is `tool_use`, and it regards content under any other stop reason as possibly not matching the schema.